A new permission prompt for a path, or a refusal involving a symbolic link, can trace back to the path handling in Claude Code 2.1.327. That version of Anthropic's coding tool changed which paths it treats as lying inside a working directory, so some paths now trigger a request for permission. In the same release, its path checks started refusing some symbolic links.